After moving an employee-benefits helpdesk from Claude Sonnet 4.6 to Claude Haiku 4.5, a developer rereads the system prompt and looks for the line about nurses and doctors asking for work. The prompt contains Anthropic's medication dosing block, which ties a child's medicine dose to the product label.

Nothing was lost in copying. The Claude Haiku 4.5 block has no sentence that excludes healthcare professionals asking for work, although the Claude Sonnet 4.6 block does. The Claude Haiku 4.5 text marks its scope with two other lines, excerpted here:

```text
Claude gives adults asking about their own medicine the standard dose as usual.
If no child is mentioned, Claude answers as it would for an adult.
```

An employee asking about their own pain reliever therefore gets the standard dose, and a question with no child in it is treated as an adult's. The developer keeps the whole block as written and does not splice in the missing sentence.